**`credentials_expire_at`**

`credentials_expire_at` is an optional date-time field on the Compliance API activity `ccr_agent_proxy_anthropic_oidc_token_exchanged`, returned by `GET /v1/compliance/activities`. It states when the cloud credentials that the Claude Code agent proxy received in exchange for a minted identity token expire. The field is unset when the cloud provider did not return a lifetime. In that case the proxy used the credentials for the single request that triggered the exchange and did not cache them.